**The matter-workspace skill and conflicts checks**

The matter-workspace skill in Anthropic's employment-legal plugin (claude-for-legal repository) manages separate folders for client engagements, but it does not run a conflicts check. Its stated position is that conflicts are the job of the practitioner or the firm. The intake interview that runs when a matter is created with `/employment-legal:matter-workspace new <slug>` only captures what the user declares.